**Q: Newer model means a higher rate, I assume? We run a mix of Claude Sonnet 5, Claude Sonnet 5.5 and two Haiku models, and may consolidate on Claude Sonnet 5.6.**

The rate rises only for the Haiku traffic. Here is how Claude Sonnet 5.6 compares with each model in your mix:

| Moving from | Price on Claude Sonnet 5.6 |
| --- | --- |
| Claude Sonnet 5.5 | Same price per token |
| Claude Sonnet 5 | Same input and output prices |
| Claude Haiku 5.5 | Higher price per token |
| Claude Haiku 4.5 | Higher price per token |

Claude Haiku 4.5 has an extra factor: identical text produces about 30 percent more tokens on Claude Sonnet 5.6, so both the rate and the count go up for that workload.